Your model gateway has its own app registration in Microsoft Entra ID and validates incoming tokens against it. To connect a self-hosted Claude Managed Agents server, find the registration's application ID URI or application ID and add `/.default`, which gives a value like `api://11111111-2222-3333-4444-555555555555/.default`. Only the gateway's registration is safe here, since whoever runs the gateway could use a token for some other resource to act as the server there. The value goes in `azure: { scope: "..." }`, inside a `credentials` block with `supplier: azure` that replaces the existing one.